**What does the API receive when my deployment file uses paths?**

*I'm wiring an agent, an environment, and a memory store into a deployment with `ant apply`, and I'd like to know how each gets translated.*

Take this frontmatter from a file in `deployments/`:

```yaml
name: Nightly review
agent: ../agents/reviewer.md
environment_id: ../environments/cloud.yaml
resources:
  - path: ../memory_stores/review-notes.yaml
    access: read_write
```

`ant apply` (`ant` CLI 1.30.0 or later) resolves each path before calling the Claude API. The `agent` value goes out as `{type: agent, id, version}`. The `environment_id` value goes out as the environment's ID. The memory store is attached through an entry under `resources`, where `path` names its file and `access: read_write` is kept beside it.